An IT administrator has set up hooks for her company's Claude Code installations through managed settings, including one that blocks a particular deployment command. Developers have begun installing mods, and she asks whether a mod could reach the command first and rewrite it or answer it before her check sees it.

The order is fixed in her favor. Hooks in managed settings run before any mod's `tool.call` hook, the handler through which a mod sees a tool that Claude is about to use. When a managed hook blocks the call, no mod's `tool.call` hook runs for that call.

Mod authors see the other side of this rule. A mod that logs or counts tool calls in a `tool.call` hook won't record a call that a managed hook blocked, because the mod's hook is never invoked for it.